Hana, a platform engineer, gets uneven results from AI coding help. Some days it goes well, and some days it goes nowhere, and she suspects the difference is in how she works. She wants a set of habits to follow.

Anthropic's Claude Code Level 1 workshop, "From Ticket to Pull Request," teaches five habits, one topic at a time, that Anthropic says make Claude Code work on any codebase. First, set the context with a CLAUDE.md, a file that can hold a team's standards. Second, manage your context. Third, plan before you build. Fourth, turn what you repeat into a skill. Fifth, let subagents and hooks check the work. Hana would practice each one on a real ticket in the workshop's codebase during the 90-minute session.